"Our image classifier is all written in PyTorch Lightning. How do we turn it into something that trains across our partner sites?" A computer vision engineer at an agricultural technology startup put that question to his teammate, who pointed him to the NVIDIA FLARE plugin listed in the Claude marketplace.

Among its skills is `nvflare-convert-lightning`. It converts existing PyTorch Lightning training code into a federated job for NVFLARE, the short name for NVIDIA FLARE. The skill does this using the Lightning Client API patch, local validation, and job export.

The framework decides which skill fits. The plugin has three conversion skills, and the other two, `nvflare-convert-huggingface` and `nvflare-convert-pytorch`, target Hugging Face trainers and plain or manual PyTorch code. Since his classifier is Lightning code, he asks for a federated NVFLARE conversion of it, which is the work `nvflare-convert-lightning` describes.